Logging out of all active sessions signs a Claude account out on every device where it was logged in. It is particularly useful in two situations: when you forgot to log out on a shared device, and when you suspect unauthorized access to the account. The action is performed from Settings > Account on the web version of Claude, and the iOS and Android apps don't currently include it.